**Q: Why would an embedding-based coding assistant suggest a function that we renamed a while back?**

Its index has probably fallen behind your code. RAG-powered AI coding tools work by embedding the entire codebase and retrieving relevant chunks at query time. Anthropic's May 14, 2026 article on Claude Code in large codebases argues that these systems can fail at large scale because embedding pipelines can't keep up with active engineering teams. When a developer runs a query, the index reflects the codebase as it was weeks, days or even hours earlier. Retrieval may then return a function the team renamed two weeks ago, or reference a module deleted in the last sprint, with no indication that either result is out of date.